# Choosing a Keep cookies value in the Claude Desktop 3P built-in browser

**Keep cookies** is a setting in the menu of the **Browser** pane in Claude Desktop on third-party (3P). It decides what happens to the sign-ins and cookies of Code sessions.

| Value | Effect | Fits when |
|---|---|---|
| **Shared** | Code sessions and tasks use the same saved sign-ins and cookies, which remain after the app quits | One website sign-in should work in both tasks and Code |
| **Per session** | Each Code session has its own sign-ins and cookies | Sessions should stay signed in separately |
| **Until quit** | The app clears Code sessions' sign-ins and cookies when it quits | Code sign-ins shouldn't outlast the app |

**Shared** is the default in Claude Desktop 20.10192.0 or later. The exception is a HIPAA-ready organization on the Enterprise Admin Console, where the default is **Until quit**. Before 20.10192.0, **Until quit** is the default for everyone.

The choice also affects two conveniences that need version 20.3155.0 or later. Both store their data encrypted on the device, and neither applies in a HIPAA-ready organization on the Enterprise Admin Console.

- **Open tabs.** A Code session's tabs return when its pane is opened again within 7 days. The default **Keep cookies** setting keeps them, and selecting **Until quit** ends that.
- **Address suggestions.** While the value is **Shared**, the address box in **Code** suggests pages visited in the last 30 days. A shorter `codeSessionRetentionDays` makes the app delete the addresses after that shorter period.